`ignoreViolations` and `enableWeakerNestedSandbox` are two configuration options of Anthropic Sandbox Runtime (srt), a tool that enforces filesystem and network restrictions on processes at the OS level. `ignoreViolations` is an object: its keys are command patterns, and each value is an array of paths where violations should be ignored. `enableWeakerNestedSandbox` is a boolean that enables a weaker sandbox mode for Docker environments, and its default is false.